With its client ID copied, the developer of a home-brewing recipe tracker assumes registration is done. The app still has no website link or logo, though, and the tracker's connector sends people back to a different address than the website does.

A newly created OAuth app for signing in with Claude (a Beta Service) has two finishing tasks in the Claude Console. First, on the **Appearance** tab, enter the app's homepage, click **Save changes**, and upload the logo after that.

The second task applies only when the product and the connector use different redirect URIs, the addresses that the browser returns to after sign-in. One was entered in the creation form. The other goes on the **Settings** tab, again confirmed with **Save changes**. Registering every needed redirect URI before publishing helps, because later changes can start a review and limit sign-in.